Two pages are the written result that a researcher should receive after an ideation session with Claude in Anthropic's bio-research plugin: a first page setting out the Core Idea and a second giving a Critical Analysis of it. This deliverable is called the Problem Ideation Document. The instruction to write it comes from `01-intuition-pumps.md`, the Intuition Pumps for Scientific Problem Ideation reference file of the scientific-problem-selection skill in the anthropics/knowledge-work-plugins repository.